`mcp_tools` and `memory_files` are arrays on `SDKContextUsage`, the structured `/context` report exported by TypeScript Agent SDK v0.3.232 and later. An `mcp_tools` entry holds an MCP tool's wire `name`, such as `mcp__linear__create_issue`, along with its `server_name` and `tokens`. A `memory_files` entry holds a loaded memory file's `path`, its `tokens`, and a source label in `type`, such as `Project` or `User`.

```typescript
mcp_tools: { name: string; server_name: string; tokens: number }[];
memory_files: { path: string; type: string; tokens: number }[];
```